**Tool schema changed mid-session. Overwrite the entry in `tools`?**

Don't. On Claude models with preserved thinking, changing `tools` can make the thinking after it invalid, and the request can get a 400 error. Define the tool in a `tool_addition` block of a system message instead, and send the beta header `inline-tools-2026-09-15`:

```json
{
  "role": "system",
  "content": [
    {
      "type": "tool_addition",
      "tool": {
        "type": "tool_definition",
        "definition": {
          "name": "get_weather",
          "description": "Get the current weather in a city.",
          "input_schema": {
            "type": "object",
            "properties": { "city": { "type": "string" } },
            "required": ["city"]
          }
        }
      }
    }
  ]
}
```

The same Claude API approach covers a tool that your app learns of only after the conversation has started. Confirm that your platform takes the header.